# Troubleshooting: a Claude Agent SDK tracker never matches TaskUpdate calls to tasks

**Symptom.** A TypeScript application on the Claude Agent SDK sees `TaskCreate` and `TaskUpdate` `tool_use` blocks in the stream, but status changes never attach to the tasks it stored.

**Cause 1: the code looks for the ID in the `TaskCreate` input.** The assigned ID is not there. Claude Code puts each tool's structured output in the `tool_use_result` field of the user message that holds the tool's `tool_result` block. For `TaskCreate` the object is `{ task: { id, subject, description? } }`, typed in TypeScript as `TaskCreateOutput`. Python receives a plain dict of that shape.

**Fix.** Park each `TaskCreate` input in a pending map under the `tool_use` block's `id`. When a `tool_result` arrives, find the entry by `tool_use_id`. Discard it if the block has `is_error` or the output lacks `task.id`. Otherwise store it as `pending` under `task.id`.

```typescript
handleToolResult(block: { tool_use_id: string; is_error?: boolean }, result: unknown) {
  const create = this.pendingCreates.get(block.tool_use_id);
  if (!create) return;
  this.pendingCreates.delete(block.tool_use_id);
  if (block.is_error) return;
  const out = result as { task?: { id: string } };
  if (!out?.task?.id) return;
  this.tasks.set(out.task.id, { ...create, status: "pending" });
}
```

**Cause 2: the code reads only `input.taskId`.** Claude Code repairs `id` or `task_id` to `taskId`, and `active_form` to `activeForm`, before executing the tool, but the stream shows the unrepaired input.

**Fix.** Accept every spelling, and read the active label this way on both `TaskCreate` and `TaskUpdate`:

```typescript
const taskId = input.taskId ?? input.id ?? input.task_id;
const active = input.activeForm ?? input.active_form;
```

**If no task blocks appear at all,** check the model. From Claude Code v2.1.268 (TypeScript Agent SDK v0.3.268), only Claude Opus 4.7, Claude Sonnet 4.6, Claude Haiku 4.5 and earlier models have the Task tools by default. Opt in elsewhere with `env: { ...process.env, CLAUDE_CODE_ENABLE_TODO_TOOLS: "1" }`.